**Q: Is effort on Claude Fable 5.2 basically a verbosity dial? That's how I've been explaining it to my team.**

No, and that description will send people to the wrong control. On Claude Fable 5.2, effort sets four things: how much the model thinks, how many tool calls it makes, how long a turn takes, and how many tokens it uses. It has little effect on the length of the assistant's responses.

To get shorter, longer, warmer, or more formal replies, change the prompt. An instruction such as "Reply in two or three sentences, in a neutral tone" targets length and tone directly. Effort and the prompt should be tuned alongside each other, with effort handling the amount of work and the prompt shaping the reply.